**Is a typo during tunnel setup permanent?**

*Inherited an MCP tunnel on Claude Enterprise. The previous admin fed setup an incorrect ID, and it got saved. Stuck with it?*

You aren't stuck with it. When setup for a Claude Enterprise MCP tunnel has stored the wrong ID, you can correct the stored value, and the same is true of a wrong domain. Anthropic covers both cases under "Wrong domain or ID": https://platform.claude.com/docs/en/agents-and-tools/mcp-tunnels/claude-enterprise/correct-a-domain-or-id. Look there before you create another tunnel, because an organization can have only 10 tunnels, and every tunnel that isn't archived counts toward that maximum. Running setup again and revoking an unused certificate authority (CA) are covered separately, as setup repairs.